Where should staff use Claude once a company starts serving customers with Enterprise Frontier Safeguards (EFS) on Claude Platform? Not in a second workspace beside the customer traffic, because workspace separation falls short. Staff usage belongs in a different organization altogether. The Verification Portal's EFS card offers to create or link one during setup, and since the link is permanent, the admin should be sure of the choice first. This second organization is called the internal organization.